After a photographer's phone is snatched at a street festival, her picture agency's tool signs her out of Claude and logs success. The developer wonders whether the tool owes a follow-up.

Sometimes it does. After the first `POST /v1/organizations/users/{user_id}/sign_out` (a beta Admin API endpoint for Claude Enterprise), check the audit log export or the Activity Feed. Send the request again after 5 minutes in either of two cases: a sign-in appears after the first request, or the person was signing in to an app such as Claude Code. If the request can't be sent, use the **Sign out everywhere** action on the Members page of claude.ai organization settings again instead.

Warn the photographer before repeating it. The second round also signs her out of any session she has started since, including one she opened herself on a borrowed computer.